**Copying, shifting and undoing prompt text with vim keys in Claude Code**

When an edit to a Claude Code prompt in vim NORMAL mode goes wrong, undo it with `u`; when it should be applied again, the repeat key is `.`. Lines are merged with `J`. Adding indentation to a line takes `>>` and removing it takes `<<`. To copy a full line, press either `yy` or `Y`, and for word-sized copies use `yw` (word), `ye` (to word end) or `yb` (back). Copied text goes in before the cursor with uppercase `P` and after it with lowercase `p`.